# `allowed_domains` or `blocked_domains`: comparing the two `web_fetch` filters

An agent defined with `anthropic_beta_bedrock_agent`, the resource for a Managed Agents agent on Amazon Bedrock in the public-beta Anthropic Terraform provider, can restrict the hosts that its `web_fetch` tool reaches. Two optional attributes under `tools.agent_toolset_20260401.configs.web_fetch` do this, and they work in opposite directions.

| | `allowed_domains` | `blocked_domains` |
|---|---|---|
| Type | List of String | List of String |
| Effect | Only URLs on a listed host are fetched | URLs on a listed host are never fetched |
| Subdomains of an entry | Also allowed | Also blocked |
| Sample entry | "docs.example.com" | "ads.example.com" |
| Most entries | 64 | 64 |
| Empty list | Rejected | Rejected |

A configuration has to pick one of them, because the two lists cannot be combined.

Their formatting rules are identical. An entry is a bare hostname, written without a scheme, a port or a path. Matching covers the named domain and its subdomains, so an entry of "example.com" also matches the host "docs.example.com". When no filter of a given kind is wanted, the attribute is left out. Writing an empty list does not work, since it is rejected.

```terraform
{ web_fetch = { allowed_domains = ["docs.example.com"] } }
```

```terraform
{ web_fetch = { blocked_domains = ["ads.example.com"] } }
```

Both lists judge a URL by its host. A separate optional attribute in the same block, `url_sources`, addresses a different question, namely which sources contribute URLs that the tool may fetch. If `url_sources` is omitted, every source is allowed.